On his first afternoon with Claude in Chrome, a retired teacher planning a walking holiday sees a box in the side panel asking whether Claude may proceed on a website. He wants to know what each button commits him to.

The box is the **New permissions required** prompt, shown on sites where Claude needs approval for every action. It offers three choices:

- **"Allow this action"** permits a single action, and Claude asks again for the next one. This is the safest option in the extension.
- **"Always allow actions on this site"** gives ongoing permission for that website. It is only for sites he completely trusts, since Claude may take unintended actions across the site.
- **"Decline"** stops Claude from taking the action.

Claude in Chrome comes with paid plans: Pro, Max, Ultra, Team and Enterprise.